Zero extra system prompt tokens is the outcome on the Claude API when a request supplies no `tools` and its tool choice is `none`. Once one or more tools are supplied, a per-model number applies; on Claude Opus 5.6, for instance, it is 285 tokens with `tool_choice` of `auto` or `none`. Such numbers measure the tool use system prompt, which the API includes automatically to let the model call tools.